**A leftover Claude process after restarting the VS Code extension**

Restarting the Claude Code extension in VS Code can leave a Claude process behind. Such a process usually exits without intervention in roughly 10 minutes, though that timing is typical rather than guaranteed. As of Claude Code 2.1.307 (October 21, 2026), the extension reports this situation through the notice that reads "still open somewhere else".